A coding assistant pastes the same long "be thorough and delegate" paragraph into every turn of a daylong session. The developer wants to announce it once, remind briefly, and retract it cleanly.

The `ModeAgent` class in the Claude API orchestration-mode example (Python SDK, `claude-opus-5-6`) uses mid-conversation system messages, which are `system` entries in `messages` on supporting models and platforms. It sends `MODE_ENTER`, the full text, on entry. `MODE_REFRESH`, one line, follows every `TURNS_BETWEEN_REFRESHERS` user turns. `MODE_EXIT` is the notice for switching off.

```python
if self.mode_on:
    if not self._mode_announced:
        self._mode_announced = True
        self._turns_since_reminder = 0
        due.append({"role": "system", "content": MODE_ENTER})
    elif self._turns_since_reminder >= TURNS_BETWEEN_REFRESHERS:
        self._turns_since_reminder = 0
        due.append({"role": "system", "content": MODE_REFRESH})
```

Sending either the full text or a refresher resets the counter, which increases by one per user turn. These names are application constants, not API parameters.